**How to interview an owner about a task: the `build-agent` method**

The `build-agent` skill in Anthropic's Small Business plugin includes a guide, "Capturing the Task", that tells Claude how to question a business owner whose task is to become a skill. These steps apply when the owner has not just performed the task in the conversation.

**1. Anchor to one real instance.** The guide warns that an abstract description produces an abstract skill, so the opening prompt points at a specific occasion:

```
Walk me through the last time you did this. What did you open first?
```

**2. Follow the actual sequence.** Claude asks what happened next, not what usually happens.

**3. Draw on the five most productive questions.** The guide lists these as giving the most useful answers:

- What did you open first?
- Where did that number come from?
- What would make you stop and think here?
- What went wrong the last time this went badly?
- What would you never want this to do on its own?

**4. Give the final two priority.** The fourth question reveals the failure mode and the fifth reveals the hard limit. According to the guide, those two answers are what turn a fragile automation into one the owner will let run unattended, so they matter most.

**5. Ask how long the task takes by hand.** The guide treats this as the ROI (return on investment) number and says it is worth asking for explicitly. A figure such as "Two hours every Monday" is what the owner will repeat when someone asks whether the skill was worth it, so the number is worth keeping.